**Blocked merges and lingering approvals after removing the app**

Merges can get stuck behind a required check, and GitHub can go on counting Claude's approving reviews on open pull requests, when a team disconnects Claude from GitHub too early. Three actions can cause this: suspending the Claude GitHub App, uninstalling it, and unlinking the GitHub organization. Each of them should wait until Claude Approvals is turned off. Claude Approvals is the check that shows which approvals a pull request still needs.